**How is an MCP tool call labeled when it shows up in a Cowork transcript from the Compliance API? Is there a special block type?**

There is no special type. In local session transcripts from Cowork and Claude Code, each connector (MCP server) tool is called under its own name, `mcp__<server>__<tool>`, and that string is the `name` of an ordinary `tool_use` block. The endpoint normalizes MCP calls and results, along with most server tool calls and results, into the standard `tool_use` and `tool_result` shapes. In Python:

```python
connector_calls = [
    b for m in page["data"] for b in m["content"]
    if b["type"] == "tool_use" and b["name"].startswith("mcp__")
]
```

Here `page` is one parsed response. The filter won't work for Claude Science, which calls connectors from code run by its `repl` tool.